Where does the infrastructure file come from? A developer at a restaurant-reservation platform registered a Google Cloud Storage bucket with Anthropic's Admin API, got an `id` back, and has started hand-writing Terraform because the response contained none.

The file for customer-owned storage in Enterprise Frontier Safeguards (beta) comes from the Claude Console, even when the Admin API did the registering. An Organization Admin downloads it as follows:

1. Open the Data retention page while in the Anthropic organization that registered the bucket, and select **Organization** at the top.
2. Click **Finish setup** beside the registered bucket.
3. Select **Terraform** and enter the Google Cloud project's ID.
4. Download `customer-bucket-setup-gcs.tf` to an empty folder.

This dialog asks for the project's ID, whereas registration took the project's number. The downloaded file creates the bucket, its encryption key, custom roles and the grants to Anthropic's accounts.